Some calls to Claude from a hotel chain's guest-message assistant fail, and the logs say only "request failed." The on-call developer can't tell a rate limit from a server fault or a dropped network link.

With the Anthropic TypeScript SDK (`@anthropic-ai/sdk`), the thrown error carries that detail. The SDK throws a subclass of `Anthropic.APIError` when it can't connect to the API or when the API answers with a 4xx or 5xx response. The error's `status` and `headers` properties hold the response's status and headers.

```typescript
import Anthropic from "@anthropic-ai/sdk";

const client = new Anthropic();

try {
  await client.messages.create({
    max_tokens: 1024,
    messages: [{ role: "user", content: "Hello, Claude" }],
    model: "claude-opus-5-6"
  });
} catch (err) {
  if (err instanceof Anthropic.APIError) {
    console.log(err.status, err.headers?.get("retry-after"));
  } else {
    throw err;
  }
}
```

The `?.` matters: when no response arrived, as with a failed connection, both `status` and `headers` are `undefined`.